**Q: I use Haiku 4.5 in Claude Code every day. Did the October 2026 removal kill it there as well?**

No. Claude Haiku 4.5 is still available in Claude Code, because the removal on October 29, 2026 didn't affect that product. What Anthropic changed that day was the model selector in chat, Claude Cowork, and Claude Design on the Free, Pro, and Max plans, including Claude Desktop and Claude Mobile. In those places, Claude Haiku 5.5 took the place of Haiku 4.5.

Claude Code is one of three places that the change left alone. The other two are Team and Enterprise plans and Claude Platform (API).